A patent-search tool's agent hit its spending cap while rewriting a results index the wrong way. The session is quiet now, but a product manager has offered to "top it up" tomorrow.

On a self-hosted Claude Managed Agents server, a session that stopped at its budget shows `idle`, with `stop_reason.type` `budget_reached` on its newest `session.status_idle` event. Its turn isn't over: it can continue as soon as someone raises or removes the budget, and the faulty rewrite would carry on.

If that turn must not continue, archive the session. Archiving blocks the continuation and needs no new pause of the agent. It also can't be undone, and the session can lose `/workspace`, so the developer copies the session's files first and archives afterward.